**We track our work in Jira. I seem to remember that the Natoma plugin for Claude lists tools for editing and commenting on issues, not just fetching them. Is that right?**

Yes. Natoma's listing in the Claude marketplace names five tools whose names refer to Atlassian or Jira: atlassianUserInfo, getJiraIssue, editJiraIssue, lookupJiraAccountId and addCommentToJiraIssue. The two you remember are editJiraIssue and addCommentToJiraIssue, while getJiraIssue is the one named for fetching an issue. The other two, atlassianUserInfo and lookupJiraAccountId, have names that concern users and accounts instead of issues. These five are part of a longer list on the Natoma page, which also includes database tools and user and group tools.